**Q: I want Claude Haiku 4.5 to work through tricky logic puzzles before answering. A tutorial said Claude picks its own amount of reasoning. Does that apply here?**

That tutorial is describing adaptive thinking, where the model decides how much to think and you steer it through effort. Claude Haiku 4.5 doesn't work that way. It uses manual extended thinking, so you switch reasoning on and size it yourself. Set `thinking.type: "enabled"` in the request and supply `budget_tokens`, the manual budget that defines this mode. For your puzzles, the amount of thinking to allow is your decision rather than the model's. If you want the self-adjusting behavior in a Haiku model, Claude Haiku 5.5 uses adaptive thinking.